**Q: I've used Terraform for years, but the Anthropic provider is new to me. My agent's web fetch tool already has an allowlist, and I assume I can layer a denylist on top to keep it off an ad host. Correct?**

No, the two lists are mutually exclusive. In the `anthropic_beta_agent` resource for Claude Managed Agents, `web_fetch.blocked_domains` cannot be combined with `allowed_domains`.

On its own, `blocked_domains` (List of String) makes the `web_fetch` tool never fetch URLs whose host is one of the listed domains or a subdomain of one. It takes at most 64 plain hostnames such as "ads.example.com", without scheme, port or path. An empty list is rejected, so leave the field out when you have nothing to block.

```terraform
tools = [{
  agent_toolset_20260401 = {
    configs = [{ web_fetch = { blocked_domains = ["ads.example.com"] } }]
  }
}]
```